A software developer at a sports equipment distributor maintains an internal order-tracking application backed by data in Snowflake. He wants to put Claude inside that application, and he would prefer not to copy the data out or rebuild the permissions that already decide who sees which tables.

Snowflake's inference API is the route for this. It is the programming interface through which Snowflake customers add Claude to their own applications and workflows, and Snowflake's Claude Marketplace listing presents it under custom AI applications. The listing makes two claims that match his preferences: "Your data stays in Snowflake and your existing access controls apply automatically." By that account, when he uses the inference API to bring Claude into the order-tracking application, the order data remains where it is and the current permissions carry over.